Imagine a set of changes to a Claude API application in which one raises spending and the others do not. A single headline time would hide how far the unpaid changes get without the paid one. The useful report lists the paid outcome next to the outcome of the no-added-cost changes alone, and gives the wait in seconds, the quality and the cost for what it presents. That format is a fixed ground rule of `/claude-api latency-optimize` in the claude-api skill.